**Q: We qualify for the grant. What logistics should I look at before committing?**

The grant-rfp-writer skill in Anthropic's Small Business plugin calls these compliance mechanics. Its go/no-go reference says they are not disqualifying in themselves but decide whether the deadline is reachable. It lists:

- The submission deadline, with its time zone and the working days left
- Portal registration
- Format constraints, such as page limits, fonts, margins and file size
- Required forms and attachments, and which need wet or electronic signatures
- The question deadline, usually well before submission and the only chance to resolve an ambiguity
- Any pre-bid conference or site visit

The last item carries a warning: attendance is sometimes mandatory, and missing it disqualifies the bidder.